Sublessor, sublessee, and original lessor fall under parties involved. Address, description, and permitted use make up property details. Start date, end date, monthly rent, and security deposit belong to term and rent, while utilities, maintenance, and repairs count as responsibilities. The landlord's consent and notice requirements form consent and notices, and furniture, parking, and subletting restrictions are special provisions. Together these six groups are the example details to extract when Claude summarizes a sublease agreement.